**I already have a Claude API key. Can I just reuse it for `/v1/compliance/*` calls? I tried a bunch of times and now I'm worried I burned our quota.**

You can't reuse it. The Compliance API accepts a Compliance Access Key or an Admin API key, and a Claude API key fails authentication there.

Your quota is intact, though. Requests that fail authentication are turned away before they reach the rate limiter, so they consume nothing. That holds for a Claude API key, for a missing key, and for an unrecognized key.

The picture changes once a key authenticates: a valid key that lacks an endpoint's required scope generally consumes one quota unit before its 403, with Security posture as the exception.